`<connection-string-for-restored-database>` is the placeholder that you fill in for `pg_restore` when testing a self-hosted Claude Managed Agents backup on Kubernetes. Start from your deployment's connection string and adjust three things. Change the database to `<database>_restored`. Leave out any password, since the command prompts for it. Point any certificate path at a copy on the machine where you run the command.

```bash
age -d -i cma-backup.agekey cma_server-<old-version>.dump.age \
 | PGSSLMODE=require pg_restore -d '<connection-string-for-restored-database>' --no-owner --exit-on-error
```